**Keeping a Code pane as a small live view**

To keep watching a terminal, browser page or iOS Simulator without the full pane, Claude Desktop's Code offered a small live view that sat in a chat corner or, when visible, in the session rail. Moving and resizing worked in the corner position, and the view could be reopened or closed. This came from the Minimize button that v4.23118.0 added on 2026-11-05, though third-party deployments did not have it yet.